**Can a Claude Managed Agents agent have its own identity when it talks to an MCP server behind OAuth? How does that differ between the Claude API and self-hosting?**

Yes, through workload authorization grants, a beta part of agent identity in Claude Managed Agents. They arrived in two steps.

On December 8, 2026, they launched in beta on the Claude API. There, an agent can call an OAuth-protected MCP server as itself, and you have no secret to store. You need to request access first at https://claude.com/form/workload-authorization-grants.

A day later, on December 9, 2026, they were added in beta to self-hosted Claude Managed Agents. In that setup, your server can get an OAuth access token for each agent in place of a token that you supply. Agents can then call MCP servers that an authorization server protects.